A one-page report that tells the story before it shows any figures, and that closes on three actions, is the format Claude is given for summarizing a small business's growth. Narrative comes at the top, metrics sit below it, and recommendations come last. This layout is defined in the output template of growth-pulse, a skill in the Small Business plugin by Anthropic, kept in the anthropics/knowledge-work-plugins repository on GitHub.